"Publish to org" submits a skill you created to your organization's library on Claude Team and Enterprise plans. You find it by opening the skill in Customize > Skills. If the organization requires review, you choose how the skill should be offered (Available to install, Installed by default, or Required) and can add release notes for the reviewer. That choice is only a proposal. An owner, or someone with permission to review requests, sees it preselected, can change it, and decides whether everyone or specific groups get the skill.